/MD for Release builds and /MDd for Debug builds are the two compiler options a Windows Zoom Meeting SDK project uses for its runtime library. Visual Studio labels the first "Multi-threaded DLL" and the second "Multi-threaded Debug DLL". Both are chosen in the Code Generation → Runtime Library field, following the project properties template in the Meeting SDK Windows reference of the partner-built Zoom plugin, hosted in Anthropic's knowledge-work-plugins repository.